**Q: I heard Sealed Safety Data vanishes for good exactly on day 28. True? And who deletes it?**

Not quite. In a customer-owned Google Cloud bucket for Enterprise Frontier Safeguards (EFS, in beta), removal happens in two stages, and the bucket's own lifecycle rules handle both. An object of Sealed Safety Data is deleted after it is 28 days old, and permanent removal follows at least a day after that.

Two storage policies in your Google Cloud organization need checking before you apply the setup file. `constraints/storage.softDeletePolicySeconds` has to allow the value 0, and `constraints/storage.retentionPolicySeconds` must not apply to the bucket's project at all.